A people-operations generalist at a logistics firm handles a bit of everything: this week a new hire's first days, next week review season, and a salary question from finance in between. He has been writing a fresh set of instructions for his AI assistant each time the task changes.

The Human Resources plugin for Claude Cowork fits this spread of work. A plugin ships with ready-made skills, and this one contains 9 of them. Together they cover recruiting, onboarding, performance reviews, comp analysis and org health reporting. Two of the recruiting skills are `/recruiting-pipeline` and `/interview-prep`. He can add the plugin in Cowork and treat its skills as starting points to customize with his own practices. Where an admin manages plugins, the Human Resources plugin may not be available to him yet.